One employee at a media agency has moved to a team that uses another Google Cloud project, and the office's part-time admin needs the Claude Office add-in to follow that change for this person alone.

The `update-user-attrs` command of the `claude-for-msft-365-install` plugin handles a single user with one Microsoft Graph PATCH that writes an extension attribute on the account:

```bash
az rest --method PATCH \
  --uri "https://graph.microsoft.com/v1.0/users/<upn>" \
  --body '{"extension_c2995f3111e74882b7a7ef9def0a0266_<key>":"<value>"}'
```

Here `<upn>` is the user's UPN, `<key>` is `gcp_project_id`, and `<value>` is the project. The add-in reads it only if the manifest has `entra_sso=1`. This is the normal path for non-secret keys such as regions and project IDs. For the secrets `gateway_token` and `google_client_secret`, the value would land in shell history and in the conversation's transcript. If that is a problem, the command's bulk path, a CSV file applied by a script, is the alternative.